An auction house is planning a cataloguing agent that looks up each lot in the house's own archive and then reads the museum page that the archive record points to. Before building it, the lead developer wants to know whether reading web pages is still possible once async tools are turned on.

It is. In Claude Managed Agents, a beta that uses the header `managed-agents-2026-04-01`, web fetch is supported in a session with async tools. The archive lookup is where care is needed, because it is a custom tool. A URL inside a custom tool's result might not count as a URL that appeared in the session, so the plan can't assume that the museum link is ready to fetch. For a page the agent must read, the application confirms that the URL is an expected one and then sends it in a `user.message`.